**Q: One of our regular employees says there's an "Org reports" item in her Claude Academy menu. Doesn't that mean everyone can read the company's report?**

No, the menu item alone grants nothing. Claude Academy shows Org reports in the avatar menu to every signed-in person, and access is decided by role. The report of members' course activity opens for your Claude organization's Primary owner, its Owners, and its Admins. It also opens for any member assigned a custom role that includes the Analytics permission. A member outside those groups who clicks the item gets a message saying that Org reports aren't available for their account. Unless your employee has one of those roles, that message is what she'll see.